A desktop assistant built by Tomasz downloads an instruction file from a connected server, and its checksum differs from the advertised one. He suspects the author just edited the file a minute ago, so his code logs a warning and passes the text to the model anyway.

That shortcut breaks SEP-2640, the MCP Skills Extension proposal (created 2026-04-23, status Final). His app is a host, and the file belongs to a skill, a directory of agent instructions whose entry lists files and SHA-256 digests in `resources`. A host retrieving a listed file MUST verify the content against that entry's digest. A mismatch might mean corruption, tampering, or staleness because the skill was updated after the listing was fetched. The cause makes no difference: the host MUST NOT use the unverified content, even when a harmless edit seems the likeliest explanation.